**Q: New to MCP here. One of my Claude Code tasks says it didn't reconnect within 300s, and another says it needs a sign-in. Where do I fix these?**

Both are fixed from the `/mcp` command in Claude Code. These messages appear on MCP tasks, which are long tool calls that run as jobs on an MCP (Model Context Protocol) server, when Claude Code can't reach the server or the task.

- Reconnect the server from `/mcp` when you see `server '<name>' did not reconnect within 300s`, or when `reconnecting…` remains.
- Sign in from `/mcp` when you see `needs a sign-in to <server>` or `server '<name>' asked for a sign-in, and none was accepted within 300s`.

The `300s` messages stay on the `/tasks` entry even after contact returns.